**A credential check that runs too long during Amazon Bedrock setup in Claude Code**

While Claude Code verifies AWS credentials during guided setup, every AWS call is bounded by the credential chain's resolution limit, which defaults to 60 seconds. The credential lookup ahead of each model check has that bound too. Users who authenticate with an Amazon Bedrock API key are the exception. For everyone else, an overrun at the verification stage of the wizard, opened with `/setup-bedrock`, produces the message `Timed out after 60s waiting for AWS`.